**Region status types for the CMEK and storage controls**

`BetaGoogleManagedProjectCMEKRegionStatus` and `BetaGoogleManagedProjectStorageRegionStatus` are the per-region status types in the Claude API's beta Data Controls API for Google-managed projects. The first belongs to the customer-managed encryption key (CMEK) control and the second to the customer-owned storage control. Each has five variants, among them not configured, pending and active:

```
BetaGoogleManagedProjectCMEKRegionNotConfigured
BetaGoogleManagedProjectCMEKRegionPending
BetaGoogleManagedProjectCMEKRegionActive

BetaGoogleManagedProjectStorageRegionNotConfigured
BetaGoogleManagedProjectStorageRegionPending
BetaGoogleManagedProjectStorageRegionActive
```